The zero-connector path is the route a recipe (a workflow) in Anthropic's small-business plugin takes when the owner has no tool in a category such as bookkeeping. The plugin's connector neutrality rule says that in this case the path runs and the category is named without a product name attached. Its sample wording is "when you pick a bookkeeping tool, connect it and this gets deeper."